**Does the Admin API's "create external key" call generate the encryption key for me?**

It doesn't. For a customer-managed encryption key (CMEK) on Claude Platform, the key has to exist in your own key service first, and the Admin API call registers it as an external key. You identify the service through the `type` value inside `provider_config`:

| Key service | `type` |
|---|---|
| AWS KMS | `"aws"` |
| Google Cloud KMS | `"gcp"` |
| Azure Key Vault | `"azure"` |

Create the key in one of those three services, and keep the values that the setup steps tell you to copy. The rest of `provider_config` is filled in from them, such as the key ARN for AWS KMS.